A skill in Claude Code can be created just by describing it in plain language. The user states the command name they want and what it should do. For example, this request asks Claude Code for a skill named `/ship` whose job is to run tests and lint before a commit:

```
make me a /ship skill that runs tests and lint before commit
```

More on skills is at code.claude.com/docs/en/skills.